**Two IDs identify a service account membership**

Reading a service account's membership record in the Claude API means naming both the workspace and the service account. Each is given as a string ID placed directly in the URL path. The workspace's ID follows `/workspaces/` and the service account's ID follows `/service_accounts/`, as this URL with shell variables shows:

```
https://api.anthropic.com/v1/organizations/workspaces/$WORKSPACE_ID/service_accounts/$SERVICE_ACCOUNT_ID
```

These slots are the `workspace_id` and `service_account_id` path parameters of the beta Get Service Account Workspace Member endpoint.